**How Tabnine measures Claude's impact**

Tabnine, an AI coding assistant, measures the impact of Claude through real-world usage data. Anthropic's case study offers one example: generating summaries of code or documentation, which Tabnine found to be 50% faster with Claude than with other models it had tested. The figure carries no model version of its own; Claude 3.5 Sonnet is the version the case study names for Tabnine's evaluation.